`server` is the existing block that receives the email settings when self-hosted Claude Managed Agents runs on Kubernetes, and they go under its `config` key. Never create another `server` block for them: given two blocks with one name, Helm keeps only the last and shows no error. The location differs for a deployment that uses the quickstart's mock sign-in provider, where the settings file to edit is `compose.config.oidc.yaml`.